# Location fields in the Claude Code status line

Claude Code's status line is a bar at the bottom of the interface that shows whatever a configured shell script prints. The script receives session data as JSON on stdin, and several fields in that JSON describe where the session is working.

The present directory appears twice, as `cwd` and as `workspace.current_dir`. The two values are identical, but `workspace.current_dir` is the preferred one because it is consistent with its sibling `workspace.project_dir`. That sibling records the directory where Claude Code was launched. When the working directory changes during a session, `cwd` and `workspace.project_dir` can differ.

A session can also include extra directories. Those added with the `/add-dir` command or the `--add-dir` flag are listed in `workspace.added_dirs`, which is an empty array when nothing has been added.

Git supplies two further pieces of location data. `workspace.git_worktree` holds the worktree name when the current directory is inside a linked worktree created with `git worktree add`, and it is absent in the main working tree. It is populated for any git worktree, whereas the separate `worktree.*` fields appear only while the session is in a Claude Code worktree session.

Repository identity is parsed from the `origin` remote:

```json
"repo": {
  "host": "github.com",
  "owner": "anthropics",
  "name": "claude-code"
}
```

These are the fields `workspace.repo.host`, `workspace.repo.owner` and `workspace.repo.name`. They are missing outside a git repository and in a repository with no `origin` remote. For a gitlab.com project nested in subgroups, `owner` carries the full namespace path with slashes, such as `"group/subgroup"`.